A speechwriter is drafting conference remarks on AI in business software. He wants an exact line from the head of a major vendor about pairing an AI model with a company's existing data and processes.

Marc Benioff, Chair and CEO of Salesforce, is quoted on that subject in Anthropic's Salesforce case study, originally published Oct 26 2026: "By fusing Claude's extraordinary reasoning with the trusted data, workflows, and governance every enterprise runs on, we're delivering a dynamic interface that thinks, reasons, and acts. This is how every business will run."

The speechwriter should present the words as Benioff's own view. "Extraordinary reasoning" is his description of Claude, and the last sentence is his prediction. For context, the same case study describes Claudeforce, from August 2026, which brings Salesforce's data, workflows, business logic, and governance directly into Claude.